A Claude for Government user who wants to check their sign-in address, the organization they belong to, their administrative permissions, or their usage and model entitlement can find all of it in one place. Those four details appear under the labels Email, Organization, Role, and Seat tier, in that order, and the page that displays them is the Account tab. None of them can be edited there.